**Two blocks on one call, one block on the next**

A Messages API response from `claude-opus-5-6` may list a `thinking` block followed by a `text` block, or only a `text` block, since an easy question might get no thinking. Indexing into `content` is unreliable for that reason. This model thinks without being asked to. Some Claude 4.6 or later models start with thinking off, and for those the request has to opt in by sending `thinking: {"type": "adaptive"}`.